**Thinking with tool use: platform list and data retention**

Thinking with tool use, Claude's reasoning within a tool loop, has stable status on seven platforms:

- Microsoft Foundry
- Claude Models on Google Cloud (Google managed)
- Claude Models on Google Cloud (Anthropic managed)
- Claude Platform on AWS
- Amazon Bedrock (bedrock-runtime)
- Amazon Bedrock
- Claude API

The feature is eligible for zero data retention (ZDR), and restrictions apply to Covered Models.